**Can I have the API retry a refused Claude Haiku 5.5 request on another model?**

*I stream replies from Claude Haiku 5.5, and now and then a safety classifier cuts one off. I was planning to switch on the option where the API itself tries a second model. Will that work?*

It won't work with that model. The option that you mean is server-side fallback, which retries a refused request on another model inside the API and adds the second model's events to the stream that's already open. Server-side fallback isn't available on Claude Haiku 5.5.

The other approach is client-side fallback, where the SDK does the retry, but on Claude Haiku 5.5 it retries only some refusals in a stream. Your handler should still check for `stop_reason` `"refusal"`, replace the partial text with a message, and remove the declined turn from the history.